**No history does not mean a one-off**

A first occurrence on a new part or process cannot be called isolated, because there is nothing earlier for it to repeat. Likewise, a lack of prior records does not show that a problem is absent, yet saying nothing leads readers to infer "no recurrence." The wording to use when no records can be checked is "no searchable history available." Both points belong to "Absent is not zero, and stale is not current," the shared guidance in Anthropic's Claude for Manufacturing plugin.